# Reference card: `TextCitation` in the Claude API C# SDK

An entry in `TextBlock.Citations` is a `TextCitation`, a union type whose concrete value tells which kind of input Claude cited and where in it the passage lies.

| Input cited | Type | Position fields | Accessor |
|---|---|---|---|
| Plain text document | `CitationCharLocation` | `StartCharIndex`, `EndCharIndex` | `TryPickCitationCharLocation` |
| PDF | `CitationPageLocation` | `StartPageNumber`, `EndPageNumber` | `TryPickCitationPageLocation` |
| Custom content document | `CitationContentBlockLocation` | `StartBlockIndex`, `EndBlockIndex` | `TryPickCitationContentBlockLocation` |
| `search_result` block | `CitationsSearchResultLocation` | `Source` | `TryPickCitationsSearchResultLocation` |

**Common field.** All four types expose `CitedText`, the cited passage. Only the way they locate it changes from row to row.

**Two ways to unwrap.** Code either pattern-matches on the union's `.Value` or calls one of its `TryPickCitation...` methods. A switch keeps several input kinds in one place:

```csharp
switch (citation.Value)
{
    case CitationCharLocation c:
        Console.WriteLine($"{c.CitedText} (chars {c.StartCharIndex}-{c.EndCharIndex})");
        break;
    case CitationPageLocation p:
        Console.WriteLine($"{p.CitedText} (pages {p.StartPageNumber}-{p.EndPageNumber})");
        break;
}
```

**Spelling.** The three document accessors use the singular `Citation`. The search result accessor uses the plural `Citations`, and so does a fifth one for web search results, `TryPickCitationsWebSearchResultLocation`. A developer who extends the singular pattern from the first three rows will type a name that is one letter off. The table shows the same split in the type names, where `CitationsSearchResultLocation` is plural and the three document types are singular.